An Enterprise plan organization's spend in unified Claude may rise or fall with its mix of work once routing is on. A chat sent to a larger model than usual costs more, and one sent to a smaller model costs less, because each chat is charged at the chosen model's regular price. Nothing extra is billed for the routing step, which is performed by Auto, the model router now in beta.